**Adding a new organization-owned Plugin through the Claude API**

An organization that wants to bring a new Plugin into existence under its own ownership does so in the Claude API by uploading the files of the Plugin's initial version. The Plugin and its first version are created together by that one upload. The operation that does this is named Create Plugin, and it is a POST request to the collection path of the Plugins resource:

```
POST /v1/organizations/plugins
```